Rafael, a release manager, reads an automated review comment that rates a change as medium risk and names one approver. He wants to find the code behind that rating, and to learn what happens when the author pushes again.

The comment came from `pr-review-crew`, the crew of Claude review agents in anthropics/claude-quickstarts. Its file `triage.py` sets the risk tier and how many people approve.

Three more files cover what happens around the result. Together, `report.py`, `land.py` and `earlier.py` handle the comment and `report.json`, how fixes go out, and what a later push carries over. The `report.json` file lists every finding and why it stood or not.

To watch a second push being reviewed, Rafael can run the demo once and then pass it the folder that it names:

```bash
python demo.py --later FOLDER
```